When Claude or another AI misses something in a dataset you know well, the miss may have either of two causes, so try describing the task more fully. If the extra detail produces the outcome you wanted, record it and supply it whenever you prompt for that task again. In other cases you have found a real capability gap. Sorting misses this way requires checking each response against known facts and keeping notes, the routine that Claude Academy's Claude 101 course builds into the delegation diligence loop.